**What is RileyBot, and what does it have to do with Claude?**

RileyBot is an AI learning assistant for K-12 students, meaning children from kindergarten through twelfth grade, and Claude is the model that powers it. Anthropic's customer case study lists the product RileyBot uses as the Claude Platform and describes RileyBot as a small company in the education industry, located in Europe. The assistant has two stated purposes. It helps students learn more effectively, and it gives teachers and parents complete transparency into the interactions children have with the AI.